**Experienced PHP dev, new to Claude. Does `create` take one big options array like a lot of API wrappers I've used?**

In the Anthropic PHP SDK, a Messages API call is written with named arguments: `model`, `maxTokens` and `messages`. The conversation under `messages` is the part that's an array, with each turn holding a `role` and `content`.

```php
use Anthropic\Client;
use Anthropic\Messages\Model;

$client = new Client();

$message = $client->messages->create(
    model: Model::CLAUDE_OPUS_5_6,
    maxTokens: 1000,
    messages: [
        ['role' => 'user', 'content' => 'Explain what a closure is.'],
    ],
);
```

Watch the casing: the token limit is camelCase `maxTokens` in PHP. The client class is `Anthropic\Client`, and `Model::CLAUDE_OPUS_5_6`, from `Anthropic\Messages\Model`, selects `claude-opus-5-6`.